**Delivery of a `failed` result: stopped versus continuing conversations**

A `failed` result, which ends an async tool call early on the Claude API, is delivered differently depending on the conversation's state. In a conversation the application has stopped working on, it is written into `messages` and becomes effective whenever the conversation is next sent, so no request is needed now. In a continuing conversation it travels with the next request. When the last response has an unanswered server tool call or MCP connector call, the rules for requests with server tools apply.